**Q: Several people have asked for the same directory connector. If I approve the request through the beta Claude API, that one call covers all of them, correct?**

Correct. An organization's Connector Request is for one directory connector, and the Approve Connector Request endpoint in the beta Claude API acts on that request as a whole:

```
POST /v1/organizations/connector_requests/{directory_connector_id}/approve
```

The call does two things. It enables the directory connector for the organization, and it approves every member who is waiting on that connector. The path takes the directory connector's ID as `{directory_connector_id}`, and the approval reaches all waiting members at once.